To tidy a repository, the developer of a plant-nursery inventory assistant plans to merge the one-time setup files into the folder that the GitHub Actions workflow applies on every push. The workflow would then maintain its own workspace and identity.

The plan conflicts with the rule's scope. The workflow runs the Anthropic Terraform provider against the Claude API under a federation rule with this setting:

```hcl
oauth_scope = "workspace:developer"
```

With that scope, the workflow can manage resources inside its workspace. It can't manage organization resources, and the workspace, the service account, the federation issuer, and the federation rule all belong to that group. The developer leaves the setup resources out of what the workflow applies. An organization admin applies them at a terminal after `ant auth login --profile admin --scope org:admin`.